How far ahead should the forecast run, and which columns are real results? A business school student filling in her first linked financial model has both questions. According to the 3-statement-model skill in Anthropic's anthropics/financial-services repository, templates covering the Income Statement, Balance Sheet and Cash Flow Statement typically project 5 years forward from the last historical year. That is the typical length, and a given template may differ.

The column labels answer her second question. The skill has Claude verify that historical columns, marked A for actuals, and projected columns, marked E for estimates, are clearly separated. Claude also confirms that the columns use fiscal year notation: FY2024A is a historical year and FY2025E is a projected one.